A trade journalist covering health technology has read about many AI trials and wants to know what one company did once its trial ended. Medgate, one of Europe's largest telemedicine providers, tested Claude Code for three months with four teams and approximately 15 engineers. Anthropic's case study reports that, following the pilot's success, Medgate has decided to roll out both Claude Code and the methodology of OWT, its consulting partner, across its entire engineering organization. The journalist should report this as a decision to roll out, which is how the case study states it. Paul de La Rochefoucauld, Medgate's CTO, said, "We're developing at startup speed with enterprise reliability." He also said, "Our ability to respond to changing healthcare needs has been completely transformed."